**Someone told me the employment-legal whistleblower checklist includes a look at timing and at how other employees were treated. True?**

That is correct. In Anthropic's claude-for-legal repository, the internal-investigation skill of the employment-legal plugin puts both on its whistleblower sources checklist, as items 6 and 8:

```yaml
  - id: 6
    source: "Comparator data — treatment of similarly situated employees
             who did not engage in protected activity"
    status: open
    notes: ""
  - id: 8
    source: "Timing analysis — proximity of protected activity to adverse
             action"
    status: open
    notes: ""
```

The comparator item concerns employees in a similar position who did not engage in protected activity. The timing item examines how close the adverse action came to the protected activity. Both start with status `open`, like every other item on the ten-item whistleblower list.